A site reliability engineer wants to try a second approach to a deployment script in a copy of his Claude Code session, and he wonders whether copying spoils what is already cached. It doesn't when he uses `/fork`. The copied session gets its isolation instruction as a message at the end of the copied conversation, so the prompt cache that the original conversation built remains intact.

Two other requests in Claude Code can also read a prefix, the start of a request, that was cached earlier. The summarization call made during compaction uses the same prefix-sharing approach. When Claude resumes a subagent, the first request of the resumed run can read the cache that the original run warmed.